Sometimes no drawing, spec, standard clause or customer PO flow-down can be found that states the requirement a part supposedly failed. In that case the nonconformance report is flagged as blocking, Claude says what was searched, and no requirement is invented or asserted to fill the gap. Blocking at this point is described as a normal, correct outcome. The instruction comes from the `ncr-writeup` skill in Claude for Manufacturing, a plugin published by Anthropic.